A chess coaching app lets students review a tournament's worth of games in one conversation with Claude. The reasoning about game two is useless by game nine, yet those thinking blocks, which hold Claude's reasoning, still occupy the transcript.

Context editing on the Claude API has a strategy specifically for them: `clear_thinking_20251015`. Place it in `context_management.edits`:

```json
{
  "context_management": {
    "edits": [{"type": "clear_thinking_20251015"}]
  }
}
```

The feature is in beta, so the request goes through `client.beta.messages.*` with beta `context-management-2025-06-27`. Context editing prunes, meaning the cleared thinking blocks are removed and not replaced by a summary, while the structure of the conversation stays intact. The other strategy type, `clear_tool_uses_20250919`, targets old tool results instead, and summarizing is the job of the separate compaction feature.